"Provide clear language context" heads Anthropic's list of best practices for multilingual content on Claude Platform. Claude is able to detect the target language automatically, but a prompt that explicitly states the wanted input and output languages makes results more reliable. The practice includes a tip about fluency too: prompting Claude to use "idiomatic speech as if it were a native speaker" enhances it.